Kofi uses `/autofix-pr` in Claude Code on a repository owned by his employer's GitHub organization, and it halts with a message about a policy before any cloud session exists.

Commands at the Claude Code prompt that start a cloud session first check Claude's access to the repository on GitHub. If GitHub refuses because an organization policy blocks Claude, Claude Code stops there and names the policy. There are three possibilities:

- **IP allow list:** an owner of the organization or enterprise needs to allow Anthropic's outbound IP addresses.
- **Single sign-on:** Kofi signs in to the organization with single sign-on on GitHub, then follows the message's steps at claude.ai/customize/connectors.
- **Microsoft Entra ID Conditional Access:** a GitHub Enterprise or Entra ID administrator needs to allow Claude in that policy.

Once the block is resolved, Kofi runs the command again.